**Where `include_inherited` goes in a full audit**

`include_inherited` isn't limited to reading one channel. An organization-wide audit with the Claude Tag API (beta, Claude Enterprise organizations only) sets it to `true` on List Slack Workspaces and again on each List Slack Channels call. Its name depends on the SDK language:

| SDK | Name |
|---|---|
| Python | `include_inherited` |
| Java, PHP | `includeInherited` |
| C#, Go | `IncludeInherited` |